How long does it take to leave a legacy codebase for a modern system, and how long before a new hire is productive? Teams use both questions to assess agentic coding, according to Anthropic. A reduction in the first duration is called migration acceleration, while new hires' time to productivity falls under onboarding speed. The two names come from the chapter "Measuring ROI" in the guide "Scaling agentic coding across your organization".